`anthropic.Anthropic(timeout=20.0)` builds a Claude API client whose requests time out after 20 seconds. The Anthropic Python SDK reads a float given to `timeout` as a number of seconds. If the argument is left out, the client uses the default request timeout, which is 10 minutes. Exceeding the limit raises `anthropic.APITimeoutError`.

```python
import anthropic

client = anthropic.Anthropic(timeout=20.0)  # 20 seconds
```